**Session routes of the MCP Inspector web backend**

Two routes on the MCP Inspector web client's Node backend sit behind the Active Sessions list:

```
GET /api/mcp/sessions
DELETE /api/mcp/sessions/<id>
```

The `GET` route lists the sessions, meaning the MCP connections the backend holds open. The `DELETE` route terminates the session whose ID is in the path. Both require the session token, the per-launch token that guards every `/api` route and appears in the URL the launcher prints.